Noor has a brand-new tutorial open on academy.claude.com in one tab, yet in the other tab Claude insists it can't find any such thing. She has repeated the exact title twice.

Timing is one likely cause. The search index of the Claude Academy connector, which lets Claude search Anthropic's free learning site, refreshes with each site release, so very new content can lag briefly. Search also covers English content only.

She has two ways forward. One is a broader keyword in place of the precise title. The other skips search altogether: she gives Claude the page's URL and asks it to read that page. Since the tutorial is already in front of her, copying the address from the browser into the chat is the quicker choice.